Changing into the Claude API skill's directory before building an eval report is a mistake, because the argument `.claude/hillclimb/<flow>/` is relative to the user's project while the scripts are relative to the skill. Stay in the project and write out the skill's base directory. Use `node` or `bun`, whichever is on PATH:

```bash
R="<base directory>/shared/evals/report"
B="$R/build-report.mjs"; [ -f "$B" ] || B="$R/build-report-lite.mjs"
node "$B" .claude/hillclimb/<flow>/
```

The `-f` test selects `build-report.mjs` when that file exists and `build-report-lite.mjs` when it does not.